**Long conversations that keep their context**

Holding an extensive conversation while maintaining the context of the entire chat was what GitLab's Taylor McCaslin valued in Claude's expanded context window (the span of text the model can consider at one time), calling it "a game-changer." Anthropic's GitLab case study reports this along with two qualities that influenced the company's choice: advanced capabilities and a human-like communication style. The product GitLab decided to adopt was the Claude Enterprise plan.